**`client.beta.messages.tool_runner()` and its spans**

`client.beta.messages.tool_runner()` is the Claude Python SDK helper that loops between Claude and your tools until Claude stops asking for one. With OpenTelemetry tracing on (a beta feature), three things get spans of their own: the loop, each request, and each tool execution. The resulting tree reveals how many round trips a question took and where the time went. A one-tool weather question sent to `claude-sonnet-5-5` produced this tree:

```
anthropic.messages.tool_runner  [INTERNAL  OK  1.94s]
    anthropic.messages.create  [CLIENT  OK  1.31s]
    anthropic.custom_tool_use get_weather  [INTERNAL  OK  0.00s]
    anthropic.messages.create  [CLIENT  OK  0.59s]
```